Priya runs her company's network edge, where a load balancer already decrypts all incoming connections. She wants the self-hosted Agent Proxy, the proxy that Claude Code runners and sessions connect through, to sit behind it.

The setting for this layout is:

```
SELF_HOSTED_AGENT_PROXY_TLS_TERMINATED_IN_FRONT=true
```

It defaults to `false`. Setting it to `true` tells the Agent Proxy that a TLS terminator, meaning a load balancer or another proxy that ends the encrypted connection, stands in front of it.

Priya has one hop to protect. Between the terminator and the proxy's listener, traffic travels as plain HTTP, and that traffic includes the credentials of runners and sessions, even the secret that a runner starts with. She should keep the hop on loopback, or on a private network that nothing but the terminator can reach.